**One credential per job in a self-hosted setup**

Agent tool calls execute on the worker host of a Claude Managed Agents self-hosted sandbox (beta), so a Claude API key left on that host could be read by them. On the Claude API the duties are split accordingly. Creating sessions and reading queue stats happen on your own machine, using the Claude API key set in `ANTHROPIC_API_KEY`. Authenticating the worker to its queue takes another secret that begins `sk-ant-oat01-`. That value is the environment key, and the worker host stores it in `ANTHROPIC_ENVIRONMENT_KEY`.